**Troubleshooting: egress policy problems after adding a forward proxy to an MCP tunnel (Helm, Claude Enterprise)**

These entries cover an MCP tunnel installed with the Helm chart, whose setup component and tunnel client reach Anthropic through an HTTP forward proxy. Omit `networkPolicy` from `values.yaml` altogether unless you use the chart's egress policy.

*An MCP server in the release's own namespace became unreachable.* A default rule allows pods in that namespace, and the first `mcpServers` entry ends that rule. List every one of your MCP servers, same-namespace ones included:

```yaml
networkPolicy:
  egress:
    enabled: true
    mcpServers:
      - {labels: {app: docs-mcp}, namespace: docs, port: 8080}
      - {cidr: 10.0.12.7/32, port: 9000}
```

*Old pods lost their connections after `anthropic` was edited.* On a running stack, a new `networkPolicy.egress.anthropic` value can cut those connections. The safe route adds the forward proxy as an `mcpServers` entry with its `cidr` and `port`, and leaves `anthropic` alone until a second egress policy change. Giving `anthropic` the proxy's IP ranges and port straight away, as in `anthropic: {port: 3128, cidrs: [10.20.0.15/32]}`, is the method for a new install.

*Only one component uses the proxy.* Confirm that `{name: HTTPS_PROXY, value: "http://proxy.example.corp:3128"}` appears under `setup.extraEnv` and also under `tunnel.client.extraEnv`, merged into existing keys such as `tunnel`.

*Settings outside the chart.* Check that the forward proxy allows the stack's connections to Anthropic and that other outbound connections, such as image pulls, have a path. If your organization has an IP allowlist, the proxy's egress address needs an entry on it.

With Argo CD, keep automated sync turned off on a running stack until you have verified the result.